Troubleshooting makes observability and traceability desirable in a financial AI agent, and regulation makes them necessary. For that reason they should be part of the agentic solution from day one. The wording of the advice is: "You'll want it simply from a troubleshooting perspective, but you'll definitely need it from a regulatory one." It comes from Anthropic's October 30, 2025 article "Building AI agents for financial services."